After publishing a Server Card, the JSON document that describes his remote MCP (Model Context Protocol) server, hobbyist developer Elias wants to know what a hosting review covers. He also wonders why one line of his report always shows as skipped.

```bash
mcp-inspector --cli --method server-card/check https://example.com/mcp/server-card
```

The MCP Inspector CLI arranges the `server-card/check` report in five groups. Document covers whether the card is reachable, valid against the v1 Server Card schema, served with media type `application/mcp-server-card+json`, and served over HTTPS. CORS preflight and CORS on GET examine the cross-origin responses. Caching looks at `Cache-Control`, `ETag` and a 304 on revalidate. Consistency compares the card with the live server.

Consistency is the group that Elias sees skipped. The CLI always skips it, because nothing is connected during this method. The web client's browser probe also has no CLI equivalent.